**Does reducing context invalidate earlier reasoning?**

It depends on how the reduction happens. In a Claude Haiku 5.5 conversation, thinking blocks are tested by the prefix check, which looks for differences in the content you send ahead of each block. A feature that alters only the model's view of that content can't register as a difference. On-demand compaction needs separate attention, because kept thinking stays valid there only under conditions particular to it. The two features that never register are context editing and compaction at a token threshold.